Bundle repository management through the Claude Tag API (beta, for Claude Enterprise organizations only) has four limits. A Bundle gives Claude GitHub access wherever it is attached in Slack, using a write access list and a read-only list.

1. The lists aren't a full audit, because a Bundle can hold access that they leave out.
2. The lists can't be locked. People can edit them in claude.ai, and the later change wins.
3. Organizations with restricted changes, including ones that store data outside the US, can't add repositories.
4. Some Bundles change only in claude.ai.